For two weeks, Lucía has been adjusting one prompt for a software company's help desk. She added the refund rules, and the replies to technical questions got worse. She repaired the technical replies, and the refund answers slipped. All tickets go through one Messages API request to Claude.

This pattern, where a fix for one kind of input makes another kind worse, is one sign that a single request isn't enough. When the fixes keep trading off like this, the next thing to try on Claude Platform is a workflow: several requests sent in an order her code sets. A first request can sort the ticket by kind, and a second can use a prompt written for that kind, so the refund prompt and the technical prompt change separately. Her test on real tickets still has to show that the replies improve.